Designing a database table for per-team Claude caps, a developer at an e-learning quiz maker needs the columns and a link back to the company-wide rows. Claude Platform's Rate Limits API gives each entry from `/v1/organizations/workspaces/{workspace_id}/rate_limits` six fields: `workspace_id`, `rate_limit_id`, `type`, `group`, `models` and `limits`. The first three look like this in an example entry:

```json
{
  "workspace_id": "wrkspc_01JwQvzr7rXLA5AGx3HKfFUJ",
  "rate_limit_id": "rlt_01NwFawrTvAijwqn8AjKVBPS",
  "type": "workspace_rate_limit"
}
```

In the example responses, `rate_limit_id` matches the `id` of the organization-level entry (`"type": "rate_limit"`) for the same group, here the one labeled "Claude Opus 5.5". An organization entry's `id` differs between organizations, however. For a key that holds everywhere, the table should store `group.id`, the `rlg_` identifier that is the same in every organization and on every workspace override.